A freelance wedding photographer comes back from a weekend shoot to a pile of unread messages. He wants help answering them, but he writes short, casual notes, and a stiff reply would not sound like him. Claude for Outlook, Anthropic's add-in for Microsoft's email app, helps users catch up on unread email and draft replies.

Anthropic's update of December 16, 2026 addressed the matter of voice. A user can tell Claude when a draft doesn't match their writing style, for example when it is too formal or too long, and can save that feedback for future email drafts. If a reply to a client comes out stiff, the photographer can tell Claude that it is too formal and save the comment so that it carries over to later drafts. Claude for Outlook is generally available on all paid plans.